An engineer at a tutoring company is writing the part of an app where teachers grant it access to their Zoom accounts. He has two blanks in his configuration: the address where a teacher approves access, and the address his code calls afterward to get a token.

The OAuth troubleshooting page of the partner-built Zoom plugin, in Anthropic's knowledge-work-plugins GitHub repository, names a separate endpoint for each job:

```
User consent:    https://zoom.us/oauth/authorize
Token exchange:  https://zoom.us/oauth/token
```

User consent is the step where the teacher agrees to the access, so the first blank gets `https://zoom.us/oauth/authorize`. Token exchange is the step where the app obtains its token, so the second gets `https://zoom.us/oauth/token`. Both addresses are on `zoom.us` and differ only in the last part of the path. The plugin's page lists them under the heading "High-Frequency Endpoint Mistake".